To get an investigation memo summarized for outside counsel with Anthropic's Employment Counsel plugin (`employment-legal`, in the claude-for-legal repository), a user gives the matter name followed by the audience value `outside-counsel`. The other two audience values are `hr` and `leadership`, and they go in the same final position. The command that accepts these arguments invokes the `investigation-summary` skill:

```
/employment-legal:investigation-summary [matter name] outside-counsel
```